# The life of a query in a TypeScript MCP client

An MCP client is the program that connects to a Model Context Protocol server and runs the server's tools. In the TypeScript client from the "Build an MCP client" tutorial, work falls into a startup phase and a query phase that repeats.

At startup the client launches the server, connects, and lists the available tools. It then opens an interactive chat, where the user types queries, watches tools execute, and reads Claude's responses.

Each query begins by joining the conversation. The client sends that conversation to Claude together with the tool descriptions, and the choice of which tools to use, if any, is left to Claude. The client executes whatever calls were requested through the server and returns the results. This cycle of deciding, executing and returning goes round again for as long as Claude asks for more tools, up to a limit held in the constant `MAX_TOOL_TURNS`. A natural language response follows, and the client displays it.

The limit exists so that a query which never settles still returns to the user. Two checks inside the loop keep the output honest:

- **`stop_reason`** is the field that says why Claude stopped. The value `max_tokens` marks a reply that was cut off, and `refusal` marks one that Claude declined to give. A client that ignores the field can mistake either for a complete answer.
- **`result.isError`** is the flag on a tool result. A tool that fails returns a result with this flag set and does not throw, so a `try`/`catch` block alone will miss the failure.

The tutorial client forwards the flag in its `tool_result` block:

```typescript
is_error: result.isError === true,
```